Bids that cannot be compared are one result of forwarding two conflicting revisions to a supplier and leaving the choice to them. A second result is that the supplier sees the plant's configuration control as unreliable, which is "a bad thing for them to know while they are pricing you." For these two reasons, sending both revisions is forbidden to Claude by the `supplier-quote-request` skill of the Claude for Manufacturing plugin, however helpful it may appear.